Some questions, a litigator has concluded, should never get a calculated answer from the Claude for Legal skill she is writing. She is unsure whether to leave refusal as an option the model may take or to make it mandatory. The contributing guide in Anthropic's anthropics/claude-for-legal repository tells contributors to make the decline pathway "a scaffold, not an escape hatch." If the right answer to some category of question is "I decline to compute," that should be baked into the skill as a hard gate. The pattern to copy is the do-not-compute rule in the `/deadlines` skill of the `legal-clinic` plugin, which the guide describes as stated plainly, non-overridable and owned by the skill. She writes her refusal the same way, directly in the skill's own instructions, in keeping with the guide's principle that the skill itself encodes the right behavior.